A freelance translator has been working with Claude all afternoon and notices that dinner time has come. She would like to find somewhere local to eat from and place an order without leaving the chat she already has open. She wonders whether anything can add that ability to Claude.

Order by Cash App is a plugin built for this. It is listed in the Claude marketplace on claude.com, and its listing says that it "brings local food ordering into Claude." The tagline on the page reads "Discover local food spots and order with a conversation."

To get it, she opens the plugin's page at https://claude.com/marketplace/plugins/cash-app and selects the "Add to Claude" link, which opens in a new tab. The plugin's purpose matches both halves of her goal: finding local food spots, and ordering from them by talking with Claude.